Choosing **Yes, and don't ask again**, saving a rule through `/permissions`, or saving a setting with `/model` applies in the current Claude Code session, and the hook that watches configuration files stays silent there. With a second session open that loads the same file, the hook fires in that second session. The hook in question is `ConfigChange`, the event for configuration file changes during a session, so a log built on it won't capture those saves from the session that made them.